An automatically raised spend limit can still show its raised amount after its expiry time has passed. The raise expires when the limit's next period starts, but the higher amount stays until Anthropic reverts it some time afterwards. For that reason a past datetime is a possible reading in the Anthropic Terraform provider (public beta). The RFC 3339 value in question is `expires_at`, nested under `items.auto_raise` in the `anthropic_beta_effective_spend_limits` data source.

```hcl
data "anthropic_beta_effective_spend_limits" "report" {}

output "amount_and_expiry" {
  value = [for row in data.anthropic_beta_effective_spend_limits.report.items : [row.amount, row.auto_raise.expires_at] if row.auto_raise != null]
}
```